A single lowercase letter can leave a Claude API batch request without its identifier. In the Message Batches API, that identifier is `custom_id`, and the Claude PHP SDK lets a developer write its key as `custom_id` or as `customID`. A third variant is passed along unchanged, so no `custom_id` ends up on the request. That variant, worth searching for in a code review, is `customId`.

```php
$batch = $client->messages->batches->create(requests: [
    ['customID' => 'req-1', 'params' => [...]],  // not 'customId'
]);
```